**Agent update fails validation after adding our research agent to another coordinator's roster. That research agent has workflows disabled. What's wrong?**

Check whether the research agent has `multiagent` set in its own config. In Claude Managed Agents (beta), only the session's coordinator delegates, so a delegation depth greater than 1 is a validation error. Putting an agent on a roster when that agent itself has `multiagent` set fails the create or update of the coordinator.

Disabling workflows on the research agent doesn't get around the rule. It applies to either multiagent type, and it applies even with workflows disabled, because the trigger is that `multiagent` is set at all. Roster only agents that have no `multiagent` setting, and let the one coordinator hand out all the work.